An engineer at a market research company runs two kinds of work for clients on the Claude API: live chat answers, and large overnight jobs sent as Message Batches. She wants each client to pay Anthropic for both kinds and needs to know which requests qualify.

Only some of them do. Linked billing, which lets a product bill a customer's usage to the customer's Claude Platform organization, is in beta for requests to `/v1/messages` and `/v1/chat/completions`. It works only when both the customer's organization and the product's organization pay Anthropic directly.

Her live answers can be billed to a client if they go through one of those two endpoints. The overnight jobs can't, because Message Batches can't bill the customer. Billable code execution can't bill the customer either, and some other things aren't supported in beta.